**Once I take over tool results in the PHP runner, I should push messages on every turn for consistency, right?**

Only on turns that produced tool results. In the Claude PHP SDK's tool runner (beta), `pushMessages()` adds your own messages, flags the state as mutated, and makes the runner skip its automatic append for that turn. When Claude made no tool call, leave the state untouched so the loop exits.

Inside `foreach ($runner as $message)`, collect the `tool_result` blocks you build in an array named `$toolResults`, and guard the call:

```php
if ($toolResults !== []) {
    $runner->pushMessages(
        ['role' => 'assistant', 'content' => $message->content],
        ['role' => 'user', 'content' => $toolResults],
    );
}
// No tool call: leave state untouched so the loop exits.
```